Impel's leadership manages its Claude agent opportunities as a portfolio and re-scores it every month against whatever new problems the company is seeing. Impel builds vertical AI solutions for automotive dealers and OEMs, and it sorts agent candidates into six root-cause problem clusters that are funded in priority order. Anthropic's customer story says the team is aiming for an agent for every job, department, role, and process.